**It's an Anthropic course, so I assume I have to use Claude for the AI Fluency exercises. I normally use a different chatbot.**

You can keep your usual chatbot. The examples in Claude Academy's "AI Fluency: Framework & Foundations" course feature Claude, Anthropic's AI assistant, but learners are welcome to work with whichever language model or AI chatbot they prefer. The reason is that the principles and skills taught in the course apply across different AI systems. What the course does require is access to some language model, since you practice by working with one directly. If you decide to try Claude instead, you can create a free account at claude.ai.